**Q: In Claude Managed Agents, I gather async tools are something I switch on at session creation. Is that so? And does it cover subagents too?**

Yes on both counts. In Claude Managed Agents, you turn on async tools when you create a session. After that, Claude and its subagents can keep working while their tools run, instead of waiting for each result before continuing. Claude can also respond to your messages in the meantime, so you can talk to it while a tool is still running. When Anthropic launched async tools on December 9, 2026, they were available on Claude Opus 4.8 and newer models, and Claude Managed Agents was in public beta.